**Which openshell-policy pieces matter once discovery is over?**

The core ones. The openshell-policy design in anthropics/claude-quickstarts has two phases: Discover, which finds out what an agent needs, and Run, which holds it to what was agreed. Its parts divide the same way. Serving both phases are the signed ceiling (the most access a kind of agent may ever have), the prover client, `prepare`, `verify-sandbox`, `check`, the hook, the ledger, the collector and the kill switch. A second group serves Discover: `grow`, `promote`, `shrink`, the breaker and the Claude reviewer.